**Worked example: committing a change to the knowledge-wiki quickstart**

Suppose a contributor wants to commit a change to `managed-agents/knowledge-wiki`, the Claude Managed Agents knowledge-wiki quickstart in the anthropics/claude-quickstarts repository. The folder's CLAUDE.md determines how the edit should go.

**Step 1: find the right file.** A change to the lead agent's prompt, to one of the consolidation agents' prompts, or to the baseline analyst's prompt belongs in `prompts/`, since all of these are kept there. A change to one of the notebook's functions belongs in `utilities.py`, where those functions live.

**Step 2: edit the notebook itself where needed.** The notebook `distill_documents_into_knowledge_wiki.ipynb` is the quickstart's source of truth. If the change concerns the notebook, the contributor edits that file directly.

**Step 3: handle the saved outputs.** After the edit, the outputs saved in the notebook may no longer match the changed source. The CLAUDE.md says to leave them alone anyway, because "they record a real run." Regenerating them for the commit is ruled out, and so is adjusting them by hand to agree with the new source.

**Step 4: commit.** The commit carries the source change, and the notebook's saved outputs remain those of the recorded run.

This rule is for people editing the folder to commit a change. A user who simply runs `distill_documents_into_knowledge_wiki.ipynb` for their own purposes runs it as normal.